**Inside the sandbox: the environment behind Claude's code execution tool**

Every program that Claude runs through the Claude API's code execution tool lives in an isolated container on Anthropic's infrastructure. The container has 1 CPU, 5 GiB of RAM and 5 GiB of disk, and its interpreter is Python 3.11.

The sandbox has no internet access. One consequence shapes all planning: nothing can be installed at runtime, so the pre-installed packages are the ones Claude's code can count on. They fall into five groups:

| Purpose | Libraries |
| --- | --- |
| Data science | pandas, numpy, scipy, scikit-learn, statsmodels |
| Visualization | matplotlib, seaborn |
| File processing | openpyxl, xlsxwriter, pillow, pypdf, pdfplumber, python-docx, python-pptx |
| Math | sympy, mpmath |
| Utilities | tqdm, python-dateutil, pytz, sqlite3 |

These groups combine within one job. A task might pull tables from a PDF with pdfplumber, clean them with pandas, fit a regression with statsmodels, draw the result with seaborn and write a workbook with xlsxwriter, all without fetching anything from outside.

A container also outlives the request that created it. It persists for 30 days and can be reused across requests, which lets a later request pick up files that an earlier one wrote. To reuse it, the application extracts `container.id` from a response and passes it with subsequent requests. Work that must survive longer than 30 days should not depend on the container as its only copy.